A vineyard's harvest-logging tool lets a Claude agent tidy grape-weight records. Its developer plans to hand the agent shell scripts too, and assumes the short list of permitted folders she configured will fence those scripts in.

That assumption fails in a self-hosted sandbox for Claude Managed Agents, where tools run in a container you control. The SDK's `AgentToolContext` has a path guardrail, but it covers exactly five file tools: `read`, `write`, `edit`, `glob` and `grep`. Those are held to the working directory plus `allowed_roots`, and `write` and `edit` also refuse anything under `read_only_roots`.

The `bash` tool is outside this check. Neither list applies to it, so a shell command is not stopped by a folder's absence from `allowed_roots` or by its presence in `read_only_roots`. This holds for the Python names and for their TypeScript (`allowedRoots`, `readOnlyRoots`) and Go (`AllowedRoots`, `ReadOnlyRoots`) spellings.